During a code review, Kwame finds that his company's Model Context Protocol (MCP) client hands servers any folder path a user types, including ones containing `../` segments. He wants the list of obligations the client has to meet.

The client is exposing MCP roots, the filesystem locations it presents to servers as relevant. Four security requirements apply at the MUST level. The client exposes only roots with appropriate permissions. It validates all root URIs to prevent path traversal, which covers the paths Kwame spotted. It implements proper access controls. It monitors root accessibility. These duties matter because roots are only informational guidance: the protocol does not enforce that a server stays inside them. Roots is deprecated as of protocol version `2026-07-28`, so alongside these fixes his team SHOULD migrate to tool parameters, resource URIs, or server configuration.